**Q: I've been working in Seurat and already CLR-normalized my antibody data. I can export that straight into totalVI, yes?**

No. totalVI needs raw counts, and its protein input must be raw ADT (antibody-derived tag) counts, not CLR-normalized values. The CITE-seq reference in the scvi-tools skill of Anthropic's Bio-Research plugin carries an explicit warning about importing from Seurat: `NormalizeData(normalization.method = "CLR")` transforms the counts, so the original assay must be used instead.

The RNA side also uses raw counts. The reference stores them in a layer of the AnnData object:

```python
adata.layers["counts"] = adata.X.copy()
```

That `counts` layer is then passed to highly variable gene selection and to `scvi.model.TOTALVI.setup_anndata` through the argument `layer="counts"`.